**Analyzing a CSV as an HTML report or in a Slack thread**

Someone with a CSV to analyze has two April 2026 Claude Cookbook examples to follow. For a narrative HTML report with interactive charts, built through file mounting and a sandboxed environment, the match is "Build a data analyst agent with Claude Managed Agents". If people should instead mention a bot with the file, get the report in-thread and ask follow-ups over several turns on one session, the match is "Build a Slack data analyst bot with Claude Managed Agents".